The troubleshooting reference of the nextflow-development skill is a file of quick fixes for common nf-core pipeline issues. The skill belongs to the bio-research plugin in Anthropic's knowledge-work-plugins GitHub repository, and the file is `bio-research/skills/nextflow-development/references/troubleshooting.md`. Its topics are exit codes, HPC/Singularity issues, pipeline failures, problems specific to RNA-seq, Sarek and ATAC-seq, resource management, and getting help.